The supported model list for structured outputs includes three Claude Fable models and four Claude Mythos models. With structured outputs on Claude Platform, Claude's response follows a JSON schema that the developer sends along with the request.

- Fable: `claude-fable-5-2`, `claude-fable-5-1`, `claude-fable-5`
- Mythos: `claude-mythos-5-2`, `claude-mythos-5-1`, `claude-mythos-5`, `claude-mythos-preview`

Among these seven IDs, `claude-mythos-preview` is the one without a version number.